# Decision guide: speed, depth and cost in the Claude Security GitHub Action

Anthropic's Claude Security GitHub Action scans pull requests and repositories for security flaws. Several inputs control how hard and how fast it works.

**If you have no reason to change the model,** leave `model` at its default, `fable`, which Anthropic recommends.

**If small pull requests need quicker feedback,** consider Sonnet 5.5 or Opus 5.5. Anthropic says either performs well on smaller pull-request scans and may be a worthwhile tradeoff for development speed, and it still recommends a final scan on Fable before merging whenever possible. The `model` input accepts an alias or a full name, and the chosen model must support auto mode. On a cloud provider, give the full name, or use an alias whose full name comes from `default_opus_model` or `default_sonnet_model`. Setting `ANTHROPIC_MODEL` in `env:` has no effect, because the action does not read it.

**If you want the same model to run faster,** set `fast_mode` to `true`, at about twice the price per token. The provider, the model (such as Fable 5.2 on the Claude API) and your organization's admin must all allow it; otherwise the log warns and the scan proceeds at standard speed. It can fail the scan behind a model gateway or on a model that has lost fast mode.

**If pull requests deserve a harder search,** raise `change_scan_effort` from `low` to `high`. That costs more and overrides `scan_effort` on pull requests.

**For other tuning,** `scan_effort` sets the scan's tier (`low`, `medium` or `high`; default `medium`), `model_effort` sets the lead session's effort (`low`, `medium`, `high`, `xhigh` or `max`; default `high`), and `scan_agents` caps concurrent scan agents at a number from 1 to 256 (default 8).